**Briefing: Browser and Network Conditions That Affect the Zoom Video SDK for Web**

Some Zoom Video SDK failures trace back to the user's browser or network. Three such conditions appear in the web troubleshooting guide of the Video SDK skill, part of the partner-built Zoom plugin for Claude in anthropics/knowledge-work-plugins.

**Browser version.** The guide puts the supported range at Chrome 80 and later, Firefox 75 and later, and Safari 14 and later.

**Access to the SDK script.** A network or an ad blocker can block `source.zoom.us`, the content delivery network that serves the SDK. The SDK global is then unavailable, and the app reports "ZoomVideo is not defined" or "WebVideoSDK is not defined". Blocking is not the only explanation for those messages, since an ES module that loads ahead of the SDK script produces them too. Where blocking is the cause, the guide suggests hosting a fallback copy, on two conditions: doing so is permitted, and the copy's version can be kept in sync with the SDK that the app targets. Its example uses curl to save `https://source.zoom.us/videosdk/zoom-video-2.3.12.min.js` as `public/js/zoom-video-sdk.min.js`, then loads that file with `<script src="js/zoom-video-sdk.min.js"></script>`.

**Camera and microphone permission.** When the browser denies access, `startVideo()` or `startAudio()` fails. The recommended handling catches the error, tests its type for `INSUFFICIENT_PRIVILEGES`, and directs the user to the browser's settings.

```javascript
try {
  await stream.startVideo();
} catch (error) {
  if (error.type === 'INSUFFICIENT_PRIVILEGES') {
    // Permission denied - guide user
    alert('Please allow camera access in browser settings');
  }
}
```